`ZoomMtgEmbedded` is the import that Zoom Meeting SDK Web 3.x code takes from `@zoom/meetingsdk/embedded`, per the SDK Upgrade Guide in the partner-built Zoom plugin (Anthropic's knowledge-work-plugins repository). Its `createClient()` method returns a client, and that client must run `init()` before it joins a meeting. The guide's example passes the `zoomAppRoot` element and the language `'en-US'`.

```javascript
import ZoomMtgEmbedded from '@zoom/meetingsdk/embedded';

const client = ZoomMtgEmbedded.createClient();

// Must init before join
await client.init({
  zoomAppRoot: document.getElementById('root'),
  language: 'en-US'
});
```